**One sentence, three metrics, three findings**

Owners who request a report are after a decision, and analysis is the job they were trying to hand off. Starting with a large table, such as 40 rows with a summary beneath, returns that job to them. A better opening gives the single sentence that matters, three headline metrics and three findings, and moves the remaining detail into the workbook. This structure is what Anthropic's Small Business plugin asks of Claude in its report-builder skill, under the gotcha called "leading with the table."